**I inherited a Claude API account that has a Priority Tier commitment. What does it actually do for us when traffic is heavy?**

The Claude API prioritizes requests in Priority Tier over all other requests. That ordering helps minimize "server overloaded" errors, including at peak times. It reduces these errors without promising to eliminate them.

By comparison, standard tier requests are prioritized alongside all other requests and get best-effort availability.

Two limits apply. A request gets this treatment only when it is assigned to Priority Tier, which requires sufficient committed input and output tokens per minute. Also, service tiers are legacy and commitments are no longer sold, so your organization can use Priority Tier through its contract end date.